Pending-to-acknowledged UI is the Claude Managed Agents client pattern that marks a sent event as pending and clears the mark when the event has been processed, using the `processed_at` field on the session stream. The pattern has one trap: assuming that the first sighting of an event always has `processed_at` equal to `null`. That assumption fails for `user.define_outcome`, `user.custom_tool_result` and `user.tool_result`, which are echoed with the timestamp already set, and their pending state never clears. Treat any event first seen with a populated `processed_at` as acknowledged immediately.